**My laptop got wiped and the only copy of my Claude API key went with it. How do I get the value back?**

Create a new key, since that is the remedy for a lost one. The Claude Console shows the full value of a Developer API key only once, at the moment you create it, so you can't go back and read it there later.

Open `platform.claude.com/keys/api-keys`, click **Create key**, and name and configure the replacement. As soon as the value appears, copy it and save it somewhere safe, such as a secrets manager, so that it survives the next wiped machine. Then set it in `ANTHROPIC_API_KEY` for the SDK and the CLI to pick up.